Setup code ported from the hosted Claude Managed Agents service breaks at the environment step if it still asks for a cloud environment, because a self-hosted Managed Agents server answers that request with `400`. The fix has two parts. Deploy your own workers, the processes that poll for work, and give them an environment of the kind your server supports, which is `self_hosted`. The environment has to be created on your server, and the workers are deployed for it.